One or two categories, picked to fit a notebook's primary focus, are assigned to each new entry in the Claude Cookbooks `registry.yaml`. Thirteen names are offered. They are Agent Patterns, Claude Agent SDK, Cybersecurity, Evals, Fine-Tuning, Multimodal, Integrations, Observability, RAG & Retrieval, Responses, Skills, Thinking and Tools. Both the list and the limit appear in `.claude/commands/add-registry.md`, the `add-registry` command that directs Claude in anthropics/claude-cookbooks.